The team behind a customer-support triage tool wants its agent to spin off small summarizing jobs. One engineer proposes handing the agent the company's Claude key so that its scripts can call the model directly. A colleague suggests storing the key in a vault, the place where Claude Managed Agents keeps credentials, assuming that this makes the plan acceptable.

Neither version is right. In Claude Managed Agents (beta), an agent should not be given an API key or an access token for the Claude API, and the vault is no exception. The rule covers every environment, meaning the configuration of the sandbox where the agent runs. It holds for cloud and self-hosted environments alike, and for both `limited` and `unrestricted` networking. The team should drop both proposals and keep Claude API credentials away from the agent.